**End-to-end Python example for editing one channel's Claude settings**

*Q: First week with the Anthropic Python SDK. Could someone show the whole flow for changing how Claude is set up in one Slack channel?*

It takes a lookup and then an update through the Claude Tag API, which is in beta for Claude Enterprise organizations. Put an Enterprise Admin API key in `ANTHROPIC_API_KEY`, list channels by Slack's own workspace and channel IDs, and store the `slch_` ID from `page.data`. Then send that ID with only the settings you want changed.

```python
client = anthropic.Anthropic()

page = client.beta.organization.claude_tag.slack_channels.list(
    slack_workspace_id="T01ABCD2EFG",
    slack_channel_id="C05HJKL6MNP",
)

for channel in page.data:
    client.beta.organization.claude_tag.slack_channels.update(
        channel.id,
        settings={"enabled": False},
    )
```

This example turns Claude off in that channel. An empty list means you need to set up the channel to give it an ID; on a Slack Enterprise Grid, look under the Grid's ID first.